**Choosing the API host in the `ant` CLI**

A museum-ticket chatbot team sends some `ant` CLI traffic to an alternative host during development. One member wants to know, before pressing Enter, where a command that also names a profile will go.

In general, the host changes through the `ANTHROPIC_BASE_URL` environment variable or the `--base-url` flag. With the latest version of `ant`, passing `--profile` changes the rules, as long as no key or token is piped to the command. `ANTHROPIC_BASE_URL` is then ignored, and the host is the first of these that exists:

1. the `--base-url` flag
2. the profile's `base_url` setting
3. `https://api.anthropic.com`

So a `--profile` command with neither of the first two reaches the default host even when the variable is set. To keep the team's host, pass `--base-url`, or store it in the profile: `base_url` is a writable key for `ant profile set`.